**Q: My understanding is that an NDA only gets GREEN from the commercial-legal plugin if it passes everything, with no "close enough." Right?**

That's right. In the nda-review skill of Anthropic's commercial-legal plugin (claude-for-legal repository), GREEN means route to signature, and it has two conditions. The NDA must satisfy every position in the team's playbook, and no term in it may trigger a RED flag under that playbook. RED is the skill's "stop, talk to legal first" result.

The skill also tells Claude to confirm each check against the plugin's config file, `~/.claude/plugins/config/claude-for-legal/commercial-legal/CLAUDE.md`, before calling an NDA GREEN. A term that deviates from the playbook moves the NDA out of GREEN.